Any workspace set up to retain data may end up holding copies of API requests and responses, in Anthropic-managed storage or in a bucket you own, and a later settings change at the workspace or organization level won't remove what was kept. This effect isn't limited to the workspaces you planned for the feature. It follows from your Claude Platform on AWS organization getting access to the Enterprise Frontier Safeguards (EFS) beta.